Automatic summarization is how Claude manages long conversations for users on paid plans with code execution enabled. As a conversation approaches its context limits, Claude summarizes the earlier messages on its own. As a result, most of these users rarely encounter a length limit error, the message shown when input exceeds the maximum length allowed, during normal use. Both conditions apply: the plan is paid and code execution is turned on.